# Code review: a manifest taskpane URL for the Claude for M365 collector

A direct-provider deployment of Claude for M365 (the Claude add-ins for Excel, PowerPoint, Word, and Outlook, here authenticating against a gateway) is adding a custom OpenTelemetry collector through its manifest.

**Submitted change**

```text
https://pivot.claude.ai/?otlp_endpoint=https://telemetry:secret@otel-collector.example.com
```

**Comment 1, blocking.** `otlp_endpoint`, the collector's base URL, contains a user name and password. The add-in refuses any address that does. Credentials belong in `otlp_headers`, the key for authentication headers.

**Second revision**

```text
https://pivot.claude.ai/?otlp_endpoint=otel-collector.example.com:8443&otlp_headers=Authorization=Bearer%20<token>
```

**Comment 2, blocking.** The `https://` was dropped. With only a host name and port, the browser reads the host name as the scheme, and the add-in refuses schemes other than `https://` and `http://`. Check for stray spaces too. One in or just after the host name makes the URL invalid, and one after `https:` points the address at the add-in's own server. Both are refused.

**Comment 3, blocking.** `otlp_headers` sits in the query string. Move it after `#` so the token stays out of server request logs.

**Approved**

```text
https://pivot.claude.ai/?otlp_endpoint=https://otel-collector.example.com:8443#otlp_headers=Authorization=Bearer%20<token>
```

**Why the address comments block the merge.** After loading a refused address, the add-in stops sending traces and logs to your collector and to Anthropic alike, and it withholds the configured headers. Only its metrics and usage events to Anthropic carry on, noting the refusal without including the address. Fixing a manifest URL afterward is costly: connected users must log out and sign in again before the correction applies, and logging out erases their saved Outlook conversations and writing style.